**Does the Google consent screen for Claude Models on Google Cloud (Anthropic managed) have to be accepted before our code can call the API? And why do some colleagues never see it?**

Your code isn't affected. That screen, where Google asks you to allow the Claude Console, concerns the Claude Console alone. API and SDK calls made from your own code don't go through it. As for your colleagues, one explanation is how they sign in: people who use Workforce Identity Federation aren't shown the consent screen. For everyone else, Google might display it when they click **Open Claude Console** on the Claude page in the Google Cloud console.